A developer finishes improving a Claude-powered meeting summarizer and is about to commit only the prompt changes. The test cases and run results sit untracked on her laptop.

At the end of an eval hill-climb (`/claude-api hillclimb`, repeated rounds of changing an app and scoring it on a fixed eval), an eval and flow directory that aren't yet committed call for a three-way choice: commit the eval, commit the eval plus transcripts, or don't commit. The choice comes with fresh file and size counts, because there are now multiple rounds. Committing the eval is the recommended option. The change going into the pull request is only half the value, and the other half is being able to re-baseline on the next model without rebuilding the eval. She checks the counts and adds the eval to the repository.